**Code review question. A teammate's `execute` override swaps a member's input before passing it to the parent. Do the Anthropic SDK's checks see the old value or the new one?**

They see only the old one. In the browser toolset of the Python and TypeScript SDKs, which is in beta, the code that precedes the parent's `execute` call is a before hook. By the time it starts, the URL policy, the file policy, and `confirm` have finished with the input that Claude sent. Changing the input there is allowed, but the SDK doesn't check the changed input again. If your teammate's hook replaces the address in a `navigate` call, the replacement goes on to the driver without passing through the URL policy, so review what that hook can produce.